**I only have four or five old documents to give the Law Student Plugin during setup. That's probably plenty, isn't it?**

It's short of the target. The cold-start interview in Anthropic's claude-for-legal Law Student Plugin (`/law-student:cold-start-interview`) aims for ten to twenty items. Below that range, your practice profile is flagged `LIMITED DATA`, and the downstream skills will be thinner until you add more. Useful materials include past outlines, graded essays, old exams, MBE sets, syllabi, and papers. Old exams from the same professor are especially worth bringing. With five documents you should expect the flag and thinner results until the collection grows.